**A job too big for one web request**

Clicking "audit my listings" on a used-camera marketplace should make Claude check each of 300 listings against manufacturer pages and fix wrong specifications. The developer first ran everything inside the button's request handler, and the page times out long before the work ends.

This workload is what Claude Managed Agents, Anthropic's beta agent harness on managed infrastructure, is best for: long-running, asynchronous tasks that take minutes or hours and need multiple tool calls.

The developer defines an agent (model, system prompt and tools) and an environment (where the work runs), then starts a session, the running instance that does the audit. The seller's request goes in as a user event. Claude runs its tools autonomously and streams results back through server-sent events, so the button's handler no longer has to carry out the whole audit itself.